**Q: Both certificate slots on my Claude Platform MCP tunnel are filled. Is it risky to run `setup init` again?**

That depends on what changed. `setup init` is idempotent over the `data/` directory: a plain re-run of `docker compose run --rm setup` reuses the tunnel ID and CA stored there, registers no new CA, and never creates a second tunnel.

A new CA is generated and registered in just two situations: `data/` is empty, or `TUNNEL_ID` has changed. In those cases the cap of two active certificates applies, so with both slots filled you should revoke one certificate in the Claude Console before running setup. This describes the programmatic access install with Docker Compose; MCP tunnels on Claude Platform are in research preview.